**Setting ANTHROPIC_API_KEY temporarily for Claude Code**

`ANTHROPIC_API_KEY` can be set so that it applies to the current terminal session only. Replace the placeholder with the real key.

macOS/Linux:
```
export ANTHROPIC_API_KEY='your-api-key-here'
```

Windows CMD:
```
set ANTHROPIC_API_KEY=your-api-key-here
```

Windows PowerShell:
```
$env:ANTHROPIC_API_KEY="your-api-key-here"
```

While the variable is set, Claude Code charges usage to the key's API account at pay-as-you-go rates rather than drawing on a Claude subscription, even if the user is logged in with one.